A plain-language description or a ready-made template is enough to begin creating an agent on Claude Managed Agents. From either one, Anthropic says, a user can arrive at a production-ready agent and secure and deploy it in minutes. Setup through Claude Code is also available, but the template-or-description route is the quickstart found at platform.claude.com, the Claude Developer Console.